To work with the subjects and documents in a Kuliko study library, Claude needs tools that can create, list and fetch them. For subjects, those tools are `create_subject` and `list_subjects`. For documents, they are `create_text_document`, `list_documents`, `get_document` and `get_document_text`. All six are provided by Kuliko AI, a study plugin listed in the Claude marketplace.